**Shopify, Stripe and a sales CSV compared as inputs to the content-strategy brief**

The content-strategy skill in Anthropic's Small Business plugin (GitHub repository anthropics/knowledge-work-plugins) writes a sales brief for a business owner. Its "More sources" reference file adds Shopify and Stripe to the data behind that brief, and the brief keeps the shape it already had. A sales CSV, meaning sales data supplied as a file, remains a third way in.

| Input | What the skill takes from it | What it is for |
|---|---|---|
| Shopify | Product-level detail | Statements about specific products |
| Stripe | Subscription and recurring revenue, where the business has any | Spotting growth that one-time sales do not show |
| Sales CSV | The sales data in the file | Producing the same brief as before |

Shopify supplies the most separate pulls. Beyond sales per SKU (per stocked item), the skill reads variant performance to learn which size, colour or option is really selling. It reads inventory on hand so that nothing close to stocking out is pushed. It also collects product images and descriptions, which pass directly to asset generation further downstream.

Stripe has a narrower job, and it applies only when the business earns subscription or recurring revenue. The skill finds it useful for a product whose one-time sales are flat while its recurring base is growing. Such a pattern changes both what gets promoted and how it gets promoted.

The CSV route was not retired when the two services were added. In the reference file's words, "The sales-CSV path still produces the same brief."